**Does the TypeScript SDK retry any 4xx responses?**

*I've been assuming 4xx means "your fault, no retry" in `@anthropic-ai/sdk`.*

Three 4xx statuses are on the Anthropic TypeScript SDK's automatic retry list: 408 Request Timeout, 409 Conflict and 429 Too Many Requests. The list also has 5xx server errors, connection errors and timeouts. By default the SDK retries up to two times, so a request gets three attempts in all.

Status is not always the deciding signal. When a response includes an `x-should-retry` header, whose value is `true` or `false`, the SDK follows that header instead of the status code. A 429 marked `x-should-retry: false` is therefore not retried. The `maxRetries` option changes the number of retries or disables them.